Maya maintains a mobile banking tutorial site whose repository runs Claude API jobs in three ways: on pushes, on pull requests, and on gated deployments. She needs to tell those runs apart when deciding which ones may authenticate.

With Workload Identity Federation (WIF), a GitHub Actions run exchanges a GitHub-signed identity token for a short-lived Anthropic access token. The GitHub token's `sub` (subject) claim already records both the repository and what triggered the run:

| Trigger | `sub` format |
|---|---|
| Push to a branch | `repo:<owner>/<repo>:ref:refs/heads/<branch>` |
| Pull request | `repo:<owner>/<repo>:pull_request` |
| Environment-gated deployment | `repo:<owner>/<repo>:environment:<name>` |

A push to `main` in `your-org/your-repo` therefore yields `repo:your-org/your-repo:ref:refs/heads/main`. Maya writes her Anthropic federation rule, which selects the runs allowed to authenticate, against the format for the trigger she trusts.